# Code review: ID token validation for Sign in with Claude

**Context.** This Python change adds Sign in with Claude (beta). It swaps our authentication library's token call for a hand-written POST to `https://auth.claude.com/v1/oauth/token`. A JWT library verifies the returned ID token, a JWT of user claims signed by Anthropic, and is configured to accept every algorithm in the discovery document. The verified claims then reach this function:

```python
import time

def check_claims(claims: dict) -> None:
    if claims["exp"] <= time.time():
        raise ValueError("expired")
```

**1. The replaced token request.** An authentication library might skip security checks when its token request is replaced. Please confirm which checks still run before merging.

**2. Token choice.** The response offers `access_token`, `token_type` (`Bearer`), `expires_in`, `id_token` and `scope`. Reading `id_token` alone is right, as sign-in has no need for the access token.

**3. Algorithms.** Taking Anthropic's public keys from the `jwks_uri` in the discovery document is correct. The algorithm list is too broad. Permit just the one our app uses, which is ES256, because we haven't switched the app to RS256.

**4. Missing claims.** Expiry is one of four conditions. Most JWT libraries handle the signature and `exp`, but many test `iss` and `aud` only if given expected values, so pass those to the library. The `nonce`, a random value that we stored with the browser session when the sign-in began, is ours to compare. Written out, the full set is:

```python
import time

CLIENT_ID = "clid_01ABcDeFgHiJkLmNoPqRsTuV"

# Call only after the signature is verified
def check_claims(claims: dict, stored: dict) -> None:
    if claims.get("iss") != "https://identity.anthropic.com/users":
        raise ValueError("iss does not match")
    if claims.get("aud") != CLIENT_ID:
        raise ValueError("aud does not match")
    if claims["exp"] <= time.time():
        raise ValueError("expired")
    if claims.get("nonce") != stored["nonce"]:
        raise ValueError("nonce does not match")
```

Any failure rejects the token.